**Where did the team's project go?**

An events coordinator cannot find the Claude project her team used for a conference. Admin Sergei sees several possible explanations: it was shelved, it was removed, or it is no longer shared with her.

The Compliance API's feed at `GET /v1/compliance/activities` has a separate type for each stage of a Claude project's life. `claude_project_created`, `claude_project_archived` and `claude_project_deleted` mark creation, archiving and deletion. `claude_project_reported` means that a project was reported, and `claude_project_sharing_updated` means that its sharing settings were updated. Sergei requests the three types that match his guesses through the `activity_types[]` filter:

```http
GET /v1/compliance/activities?activity_types[]=claude_project_archived&activity_types[]=claude_project_deleted&activity_types[]=claude_project_sharing_updated
```